# Checklist for drafting improvement suggestions with the skill-creator analyzer

This checklist follows `agents/analyzer.md` from the skill-creator plugin in `anthropics/claude-plugins-official`.

**1. Confirm the mode.** Improvement suggestions come out of post-hoc analysis, which follows a blind comparison and addresses the skill that lost. The analyzer's other mode, benchmark analysis, surfaces patterns and anomalies across multiple runs and makes no suggestions for the skill.

**2. Test each weakness for causation.** The Post-hoc Analyzer's guidelines have Claude ask whether the weakness in the skill actually caused the worse output or was only incidental.

**3. Test each fix for generalization.** The question is whether the improvement would help on other evals too.

**4. File the suggestion under one of six categories.**

| If the change is... | The category is... |
|---|---|
| An edit to the skill's prose instructions | `instructions` |
| A script, template or utility to add or modify | `tools` |
| Example inputs/outputs to include | `examples` |
| Guidance for handling failures | `error_handling` |
| A reorganization of skill content | `structure` |
| External docs or resources to add | `references` |

In the file's sample output, adding a `validate_output.py` script is filed under `tools`, and fallback instructions for an OCR failure are filed under `error_handling`.

**5. Order by impact.** The changes most likely to have altered the outcome of the comparison take priority.

**6. Check the tone.** The guidelines tell Claude to stay objective, which means analyzing what happened and leaving editorial comment out.